**Web, Desktop or Mobile: Choosing How to Reach Claude for Education**

A student with a university-sponsored Claude for Education account has three ways to reach Claude. The choice depends on the device at hand and on the features needed.

| Option | Where to get it | Requirement |
|---|---|---|
| Web browser | claude.ai | Any desktop or mobile browser |
| Claude for Desktop, Mac | Claude downloads page | macOS 11 (Big Sur) or higher |
| Claude for Desktop, Windows | Claude downloads page | Windows 10 or higher |
| Mobile app, iOS | App Store | iOS 17.0 or later |
| Mobile app, Android | Google Play Store | Android 8.0 Oreo or later |

**Choose the browser** when you don't want to install anything, or when your operating system is older than the app requirements. Visit claude.ai and sign in with your university email.

**Choose Claude for Desktop** when you want Claude as an installed application on a Mac or Windows computer. It opens from the Applications folder on macOS and from the Start menu on Windows.

**Choose a mobile app** when you want photo analysis or voice dictation, which are additional features of the iOS and Android apps. Sign in with the same university account that you use on the web.

Picking one option doesn't rule out the others. Conversations synchronize across all of these platforms, so a discussion begun in Claude for Desktop can be continued later in a browser or on a phone.